Six months ago, a telecom's developer built a Claude Enterprise reporting job that reads organization events. Now management wants group names and roles in the same report. She asks the organization owner to add one more permission to the existing credential.

The owner cannot, because the scopes of a Compliance Access Key, the claude.ai credential for the Compliance API, are immutable after creation. Changing them means replacing the key:

1. Create a new key on the API settings page in claude.ai with the complete set wanted, here `read:compliance_activities` and `read:compliance_org_data`.
2. Store the new secret and point the job at it.
3. Delete the old key.

Narrowing works the same way. A key that was granted too much cannot be trimmed; create one with fewer scopes, then delete the original.